A failure flag alone isn't enough for a tool result in the Claude Messages API; the result also has to describe what went wrong. Whether a `tool_result` signals failure through `status: "failed"` or through `is_error: true`, its `content` must be present and non-empty. This block has none:

```json
{
  "type": "tool_result",
  "tool_use_id": "toolu_example",
  "is_error": true
}
```

Adding `content` such as "The file was not found." resolves the problem. Without it, the API rejects the request before calling Claude, with the 400 error "content cannot be empty if `is_error` is true".